**A chat that summarizes itself far too often**

Ingrid copied a sample chat loop into her interior-design advice app, written with the Anthropic Python SDK. Users complain that it stops to summarize after just a few exchanges.

The cause is one line from the manual context compaction example in the Claude Cookbook (November 2025), where compaction means replacing the history with a summary once token usage passes a limit:

```python
COMPACTION_THRESHOLD = 3000 # Compact when tokens exceed this (low for demo purposes)
```

The value of 3,000 tokens was deliberately low so that readers could watch compaction trigger in a short demo. Real applications should use larger thresholds. A threshold set too low carries another risk, since the summary itself could trigger a compaction. Ingrid keeps the loop, raises `COMPACTION_THRESHOLD`, and experiments with different settings to find what works for her design conversations.